People's access to files and email in Microsoft 365 stays the same when an Owner stops Claude from acting on content with a given classification. That is how label blocking works in Claude Enterprise: adding a Microsoft Purview sensitivity label to the blocked list restricts Claude in the Microsoft 365 connector and the Office add-ins, while Microsoft 365 access is left untouched for everyone.